The `CLAUDE.md` file of the knowledge-wiki quickstart in `anthropics/claude-quickstarts` gives Claude guidance for setup requests. When a user asks to be walked through setting the quickstart up, Claude is told to read `skill.md` in the same directory and follow it step by step. The file says "Do not improvise the setup", and gives the reason: the SDK version, the SEC user-agent and the fetch order all matter.